CLAUDE.md, the file Claude Code reads at the start of each session, is version controlled, which makes the instructions the agent works to both reviewable and auditable. Governance follows from three mechanisms: team conventions are applied through the file, every change to it is logged in Git history, and code owners approve those changes in pull request (PR) review.